**How to get from request to approved outline with the competitive-analysis skill**

These steps follow the two phases that the competitive-analysis skill in Anthropic's anthropics/financial-services repository sets for Claude before any slide of a competitive deck exists.

1. **Ask first.** Phase 1 calls for the `ask_user_question` tool ahead of research and slide-building. It accepts up to 4 questions, so collect them in a single round where possible. Guessing is ruled out because "competitive analysis" can mean a 5-slide market map or a 20-slide peer benchmarking deck.

2. **Cover four points.**
   - *Scope:* one target company with competitors around it, or several companies side by side with no protagonist.
   - *Competitor set:* exactly the companies that the user names, or a proposed set for the user to confirm.
   - *Audience and depth:* a quick read, or a full primer that needs market sizing, industry economics and history.
   - *Investment context:* whether bull/base/bear scenarios and signposts are needed. These are skipped for a strategic review that is not an investment thesis.

3. **Check uploaded data.** If the user supplied an Excel or CSV file of competitor data, confirm which columns map to which metrics before pulling numbers. Use the values exactly as given, with no recalculating or re-rounding.

4. **Propose an outline.** Phase 2 asks for slide titles and one-line content notes. `ask_user_question` also suits the structural choices here: a 2×2 matrix, radar or tier diagram for positioning, and grouping competitors by business model, segment or posture.

5. **Wait for a yes.** No slides are created until the outline is approved. A competitive deck is 10-20 slides of interlocking content, so rebuilding is expensive and the outline is the cheap place to iterate.